**Q: How do I get Claude to include specific Excel features, like filters or data bars?**

Ask for the feature by name. When the Claude app creates a spreadsheet, it can add heat maps, frozen panes, data bars, dropdown filters, conditional formatting, clickable links, cell comments, formulas, charts and more. A short phrase in your prompt is enough:

> add heat maps to show patterns

> include dropdown menus for filtering

In a travel comparison, for instance, you could request frozen panes so the headers stay visible as you scroll, data bars on the 7-day costs, and cell comments that explain how each rating was determined.